Every month an independent bookshop totals returns across dozens of titles. Its Go service gives Claude a sales lookup tool, and the developer would like code that Claude runs to call the lookup and do the adding up.

That is programmatic tool calling on the Claude API: a custom tool is made callable from the code execution tool. The Anthropic Go SDK needs two things in `Tools`, with no beta namespace or header. Declare the code execution tool, and name it in the custom tool's `AllowedCallers`.

```go
Tools: []anthropic.ToolUnionParam{
    {OfCodeExecutionTool20260120: &anthropic.CodeExecutionTool20260120Param{}},
    {OfTool: &anthropic.ToolParam{
        Name:           "get_sales",
        Description:    anthropic.String("Get sales for a title. Returns JSON."),
        InputSchema:    anthropic.ToolInputSchemaParam{Properties: map[string]any{"isbn": map[string]any{"type": "string"}}, Required: []string{"isbn"}},
        AllowedCallers: []string{"code_execution_20260120"},
    }},
},
```

A pending call comes back as a `ToolUseBlock`. The next request must pass the container id, or the API rejects it, and its user message must hold only `tool_result` blocks.